**Can I keep my `before_id` loop for good if I send the Managed Agents header?**

*It works today and I'd rather not rewrite pagination.*

It works only under one specific beta version. When a `GET /v1/files` request to the Claude Files API carries `anthropic-beta: managed-agents-2026-04-01` and does not carry `files-api-2025-04-14`, the older `before_id` and `after_id` cursors are still accepted as a compatibility allowance.

Two limits apply. You can't combine those cursors with `page` or `ids[]`, and later Managed Agents beta versions receive the plain shape without the allowance. In the plain form of the endpoint, `before_id` and `after_id` return a 400 error. Before moving to a later beta version, change the loop to read `next_page` from each response and pass it back as `page`.